Claude Sheets is a spreadsheet capability in Claude that Anthropic announced as available in beta on November 10, 2026. It belongs to Artifacts, the Claude feature under which Anthropic's changelog lists the release. With it, Claude builds a spreadsheet from a prompt, including tabs and formulas, and the user, their team and Claude then edit that spreadsheet together.